Whether an organization is creating Claude Code managed settings for an RBAC (role-based access control) Group or replacing the ones that the group already has, the Claude API handles the job with one operation. The request is a POST addressed to the group by its ID:

```
POST /v1/organizations/claude_code/managed_settings/rbac_groups/{rbac_group_id}
```

The name of this beta organization endpoint is Set RBAC Group Claude Code Managed Settings.